Refusal is the outcome in two situations when a certain Claude Code mod is holding a risky command: the user presses Enter right after the pane opens, because Cancel starts with the focus, or an error happens during the hold. Overlapping holds are put in a queue, and a press of Proceed or Cancel always applies to the command on display. These behaviors are part of Blast Radius, published in anthropics/claude-code-playground.